Before anything in a pitch deck template is changed, Claude is supposed to work out where each piece of data belongs. That means looking at the template visually first, finding its placeholder areas and content boxes, and matching source data to sections. It also means spotting the colored instruction boxes that the task creator left as guidance and recording any gaps or mismatches between data and template. In the pitch-deck skill from Anthropic's anthropics/financial-services repository, this work is Phase 2, called content mapping.